A graduate student on Claude's Free plan reads about two things she wants to try. One is a feature that brings the web into Claude's work. The other is a part of the desktop app she hasn't used. She looks for both and can't get either to work on her account.

The features are Research and Cowork, and her plan is the reason. Both require a paid plan: they are available on Pro, Max, Ultra, Team, and Enterprise, and not on Free. Research is one of the Claude features for working with tools, company knowledge, and the web. Cowork sits beside Chat and Code in the Claude desktop app. To try them hands-on she needs one of those five plans. She can still take Claude Academy's Claude 101 course, which covers both, with her Free account.